**Choosing among fixes for shared lists in a threaded scraper**

When threads share result lists without synchronization, a Python scraper can be repaired in more than one way: protect the lists with a lock, replace them with thread-safe queues, or let only the main thread gather the values that the futures return. Claude Sonnet 4.6 (`claude-sonnet-4-6`) lays out all three and prefers the last, which it calls both the best and the cleanest approach because it avoids shared state. That recommendation is Option 3, "Collect Results from Futures," in the web scraper review from the Claude Cookbook memory tool tutorial, dated May 22, 2025.